**`typeof SharedArrayBuffer` and `window.crossOriginIsolated`**

`typeof SharedArrayBuffer === 'function'` and `window.crossOriginIsolated` are the two checks that the Zoom plugin's guide uses to verify SharedArrayBuffer in a Zoom Meeting SDK Web app. The first reports whether SharedArrayBuffer, the web API for shared memory in JavaScript, is available. The second reports whether the page is cross-origin isolated, which SharedArrayBuffer requires. Both can be run in the browser console.

```javascript
// Check if SharedArrayBuffer is available
console.log('SharedArrayBuffer:', typeof SharedArrayBuffer === 'function');

// Check cross-origin isolation
console.log('Cross-Origin Isolated:', window.crossOriginIsolated);
```